**When I install a Claude for Legal plugin it asks about this project only versus all projects. Project-only is the safer pick, surely?**

The Claude for Legal QUICKSTART.md advises the opposite: pick user scope, meaning all projects. It admits that project scope feels safer, but project scope blocks the plugin from reading files outside the project folder, such as outlines in Downloads, a contract in Documents or a client file in Dropbox. Most skills need to read your files.

According to the same guide, user scope gives the plugin no extra file access. The plugin can only read files you explicitly point it at or that are in the current directory. User scope just means it works from any folder instead of one.